Owen manages a help desk and knows that his developer's ticket sorter makes mistakes, but a single accuracy number does not tell him which queues get each other's mail. He wants a picture he can read in a meeting. The Claude Cookbook guide "Classification with Claude" (May 19, 2024) includes a Python function for this, `plot_confusion_matrix(cm, labels)`. It uses matplotlib to draw a confusion matrix, a grid counting how often each true category received each prediction. Predicted labels run along the x-axis and true labels along the y-axis, as these lines from the function set out:

```python
plt.xlabel("Predicted Labels")
plt.ylabel("True Labels")
plt.title("Confusion Matrix")
```

The developer passes in `cm`, computed with scikit-learn's `confusion_matrix`, and `labels`, the list of category names. Each cell displays its count, so Owen can see which categories are confused with each other and where the classifier struggles.